The Tunnels API of the Claude API is a research preview, and that status has two practical consequences. First, requests such as `GET /v1/tunnels/{tunnel_id}/certificates` need the beta header `anthropic-beta: mcp-tunnels-2026-06-22`. Second, the API may change without a deprecation period, so code written against its current paths, parameters and response fields has no guaranteed transition window before a change takes effect.